**Q: Every automated scanner I've used buries us in false alarms. Can the Claude Code GitHub security action be tuned, or do we just live with the noise?**

It can be tuned. When the Claude Code security review GitHub action reviews a pull request, it applies filtering rules whose purpose is to reduce false positives (findings that are not real problems), and those rules are customizable. You can also match the action to your team's security policies in two ways: set specific rules for your codebase, and adjust sensitivity levels for different vulnerability types. Installation and configuration instructions are in the `anthropics/claude-code-security-review` repository on GitHub.